**A 90-day lifetime and what it asks of the host**

Ninety days is how long the proxy's server certificate lasts when a Claude Enterprise MCP tunnel on Docker Compose uses a setup token or your own certificate authority (CA). For those two options, something has to run every day under an account that can use Docker, and someone has to be alerted if a run fails; cron is one way to trigger it. Unless the install uses your own server certificate, that daily task is the scheduled certificate renewal command.